An engineering manager installed a plugin that ships a refactoring helper for Claude Code. She edited the helper's file to change how it handles approvals, and nothing happened. The helper is a subagent, and the setting she changed is the `permissionMode` frontmatter field, which selects the subagent's permission mode. Its values are `default`, `acceptEdits`, `auto`, `dontAsk`, `bypassPermissions`, `plan`, and `manual`, where `manual` is an alias for `default`.

For security reasons, Claude Code ignores `permissionMode` on subagents loaded from a plugin. To make it apply, she copies the agent file into `.claude/agents/` or `~/.claude/agents/` and sets the field there:

```yaml
---
name: refactorer
description: Refactors modules on request
permissionMode: acceptEdits
---
```

Adding rules to `permissions.allow` in `settings.json` or `settings.local.json` is another route, but those rules cover the entire session, not only that subagent.